A Java service at a courier firm uploads route-exception playbooks for each depot, and its developer is sketching a scheme that appends a counter to every label so that no two collide. She also never set a label on the first upload and wonders where its title came from.

These playbooks are custom skills for Claude Managed Agents (beta), created through the Skills API. The label is the optional `display_name` field, written `displayName` in Java and PHP and `DisplayName` in C# and Go. When the create request omits it, the display name is taken from the `name` field in the skill's `SKILL.md`, which explains the first title.

An explicit value can run to 255 characters and doesn't need to be unique within the workspace, so the counter scheme can go. Agents refer to a custom skill by the `skill_*` ID returned at creation.